**The `/v1/agents` endpoints**

`/v1/agents` is the base path for six agent endpoints in the Claude API beta reference. They create, list, get, update and archive agents, and list an agent's versions.

```
POST /v1/agents                       Create Agent
GET  /v1/agents                       List Agents
GET  /v1/agents/{agent_id}            Get Agent
POST /v1/agents/{agent_id}            Update Agent
POST /v1/agents/{agent_id}/archive    Archive Agent
GET  /v1/agents/{agent_id}/versions   List Agent Versions
```

The three that create or change an agent use POST, and the three that read use GET.